**What a Claude skill contains**

A Claude skill bundles three types of content: instructions, reference materials, and scripts. A skill folder, for example `my-skill-name`, holds `SKILL.md`, the instruction file, alongside folders named `scripts`, `references` and `assets`:

```
my-skill-name/
  SKILL.md
  scripts/
  references/
  assets/
```

Knowing these components helps you articulate what you need when creating a skill with Claude.